**The right plan rather than an upsell**

Buyers who end up on the plan that suits them, rather than being upsold, are likelier to remain customers and to have a better experience, in the view of Anthropic's sales team. For some small teams, the suitable choice is the Team plan and not Enterprise. The sales team therefore accepted as a feature, Carl Johnson of Anthropic reported in September 2026, that small teams are often steered toward Team by the company's Claude-powered buying agent.